The editor of a crossword syndicate assumed that splitting 120 puzzles among many agents would also catch more bad clues. The check now finishes sooner and touches every puzzle, yet she wants fewer errors to slip through and asks the developer what to change.

Two different gains are involved in a dynamic workflow run on Claude Managed Agents (beta), where the agent writes a workflow that hands items to other agents. Reading in parallel and combining the findings gives speed and coverage. What raises quality is a review of every item, requested in the system prompt:

```text
Then have a second agent review every puzzle, not only the flagged ones, and look for what the first one missed.
```

The price is roughly one extra agent per item, about 120 more here, and each uses tokens. The developer tells the editor that before adding the line.